A consultant preparing a workshop on securing AI agents needs to know what one reference covers before he assigns it to participants. Anthropic's guide "Zero Trust for AI agents" lists four topics. The first is how to establish secure foundational capabilities through a tiered framework. The second is how to identify trending threats, paired with practical mitigation strategies. The third is how to build an implementation workflow for deploying agents securely. The fourth is how to run defensive operations at the speed autonomous threats demand. These topics serve the guide's overall aim of applying Zero Trust to agentic deployments while addressing current threat vectors. The consultant can map his sessions onto them, moving from foundations and threats to deployment and ongoing defense.